**Does web fetch always hit the live page? I've been assuming each call is a real-time request.**

Not necessarily. Claude's web fetch tool may serve cached content, so a result might lag behind the live page. The `use_cache` parameter governs this, and its default is `true`, meaning cached content is allowed. Setting `"use_cache": false` skips the cache and retrieves a fresh copy.

The parameter exists only on `web_fetch_20260309` and later versions, `web_fetch_20260318` included. Skipping the cache makes fetches slower, so reserve it for two cases: the user explicitly asks for fresh content, or the source changes rapidly. On Microsoft Foundry, deployments hosted on Azure support only `web_fetch_20250910`, so they have no cache bypass.